Friday updates, Monday catch-ups, meeting prep and inbox triage share a trait: they come around again and again, but none of them ever justified a tool of its own. Anthropic says this category of recurring work can happen in the background once a user's folders and apps are connected to Claude Cowork. The claim comes from the company's Claude Cowork product guide.